**How to start a retrieval project with Claude on Amazon Bedrock**

Retrieval augmented generation (RAG) lets Claude draw on your own knowledge bases or support documents when it answers domain-specific questions. These steps follow the documentation of the time, as captured in the Claude Cookbook RAG guide published July 2, 2024.

**Step 1: set up the AWS CLI.** Install it and configure it. This is one of the two initial requirements for reaching Claude through Amazon Bedrock.

**Step 2: install an SDK.** This is the other initial requirement. Authenticating and creating a client are later implementation work, so leave them until both installations are done.

**Step 3: check which Claude models your region has.** The general form of the command is:

```bash
aws bedrock list-foundation-models --region=<region> --by-provider anthropic --query "modelSummaries[*].modelId"
```

The `<region>` placeholder must be replaced. For `us-west-2`, the command reads:

```bash
aws bedrock list-foundation-models --region=us-west-2 --by-provider anthropic --query "modelSummaries[*].modelId"
```

The result lists the Claude models available in that region.

**Step 4: choose how to adapt the model to your documents.** Two points favored prompt engineering over fine-tuning. A fine-tuned model runs the risk of catastrophic forgetting, in which general knowledge is lost, while prompt engineering preserves that knowledge. Prompt engineering was also described as the more effective way to help a model comprehend and make use of external content, and retrieved documents are exactly that kind of content.